**My understanding is that in the Zoom Video SDK for Web you render other people's video in response to an event. Is that right, and what does the handler look like?**

Yes, rendering is event-driven. Listen for `peer-video-state-change` and read `action` and `userId` from the payload. When `action` is `'Start'`, attach that user's video and append the returned element to a container. For any other action, detach it. Here `stream` is the result of `client.getMediaStream()`, obtained after joining:

```javascript
client.on('peer-video-state-change', async (payload) => {
  const { action, userId } = payload;
  
  if (action === 'Start') {
    const element = await stream.attachVideo(userId, VideoQuality.Video_360P);
    container.appendChild(element);
  } else {
    await stream.detachVideo(userId);
  }
});
```